An empty list in `content`, alongside null values for `files`, `generated_files` and `artifacts`, is what a message looks like in the Claude Compliance API once its chat has `deleted_at` set. Two different kinds of emptiness are involved: `content` remains a list with no items, and the other three fields are null. This rule is documented for `MessageListResponse`, the object representing one message in a chat conversation.